`workersPolling` (Java and PHP), `WorkersPolling` (C# and Go) and `workers_polling` are spellings of the same field in the response from `GET /v1/environments/{environment_id}/work/stats` for self-hosted Claude Managed Agents (beta). The field counts the workers that polled within the last 30 seconds. Among the queue statistics, it is the one intended for liveness alerts.